**Q: Just checking my notes: Anthropic predicts automated agents will handle threat detection and response, because the threats themselves will be autonomous. Correct?**

That matches the prediction. Anthropic's 2026 Agentic Coding Trends Report forecasts the rise of agentic cyber defense systems, which it describes as automated agentic systems that enable security responses "at machine speed." These systems automate detection and response so that defense can match the pace of autonomous threats. The forecast is one of three under Trend 8, on agentic coding improving both security defenses and offensive uses. The other two are that security knowledge becomes democratized and that threat actors scale their attacks.